One AWS-based company has two Claude workloads on Amazon Bedrock: a white-label helpdesk tool sold to other businesses, and an internal wiki summarizer that only employees use. A product manager files a single ticket asking for zero data retention (ZDR) on both. The ticket needs splitting, because the path depends on who the ZDR is for. For the helpdesk tool's end customers, follow the steps called "Set up ZDR for your end customers." For the wiki summarizer, which is the company's own use, ask the Anthropic account team how to start. In neither case is the ordinary linked cloud account flow the entry point, since ZDR on Amazon Bedrock starts the link from AWS. A company that offers end customers ZDR should also contact its account team before linking a cloud account.